So I've imported `com.anthropic.models.messages.*` for my first Claude program in Java and figured the client would come along with it. It didn't. Is the client in another package?

**Reply:** Yes, the Claude API Java SDK keeps its client types apart from its data types. `AnthropicClient` and `AnthropicOkHttpClient` are imported under the `com.anthropic.client` / `com.anthropic.client.okhttp` prefixes. The request and response types live under `com.anthropic.models`; the package you already imported holds the non-beta ones, such as `MessageCreateParams` and `Message`.

```java
import com.anthropic.client.*;
import com.anthropic.client.okhttp.*;
import com.anthropic.models.messages.*;
```

Adding the first two lines makes both client classes resolve. The third line covers the types for calls through `client.messages()`.